Repository skill discovery in Claude Managed Agents (beta `managed-agents-2026-04-01`) runs when a session that mounts a GitHub repository starts. It scans the root `.claude/skills/` directory and places each skill's name, description and sandbox path in the agent's system prompt. With `anthropics/claude-cookbooks` mounted and `claude-sonnet-5-5` as the model, the question "What skills are available to you in this repo?" is answered from that prompt: the agent names `cookbook-audit` and the path of its `SKILL.md` without exploring files. Discovery works only on Anthropic-hosted (`anthropic_cloud`) environments.